An IT manager at a publishing house deployed a short list of approved tool servers for Claude Code. A week later he saw a developer using a server that was not on it. The developer had simply approved it in her own settings file.

This is how `allowedMcpServers`, the allowlist of MCP servers users can add, behaves by default. It can go in any settings file: user (`~/.claude/settings.json`), project (`.claude/settings.json`), local (`.claude/settings.local.json`) or managed. For servers users add, Claude Code merges the entries from every file into one allowlist unless `allowManagedMcpServersOnly` is set. The developer's entry joined the manager's list.

To keep users from adding entries, he deploys both keys in managed settings:

```json
{
  "allowManagedMcpServersOnly": true,
  "allowedMcpServers": [
    { "serverName": "github" }
  ]
}
```

Claude Code then ignores allowlists in user, project and local settings.